Students using a citation-formatting helper occasionally supply a URL, and the backend grants Claude page-retrieval ability for just those turns. The long style-guide instructions, which should be reused from cache, get reprocessed each time the ability appears or disappears.

That ability is the Claude API's web fetch tool. Enabling or disabling it between requests invalidates two levels of the prompt cache, system and messages. In the hierarchy `tools` → `system` → `messages`, the style guide sits at the system level and the student's conversation at the messages level, so both are lost at every switch.

The way to avoid this is to decide at the start of a conversation whether web fetch is on and hold that setting throughout. On models with preserved thinking there is a further risk: editing the tools invalidates thinking blocks after the edit, and sending those blocks back can return a 400 error.